Jonas built a tool search for his marketing agent, but every query returns complete schemas in one flat list. A quick look at what exists eats a lot of context, and email tools appear jumbled among analytics tools.

Two implementation guidelines for progressive discovery in the Model Context Protocol (MCP) address this. Progressive discovery means the host application loads tool definitions into the model's context only as needed.

The first guideline is to offer multiple detail levels. The model should be able to choose among name-only, name-and-description, and full-schema responses, so a broad survey stays small and the full schema arrives only for a tool it means to call.

The second is to group tools by server. When results are organized by the MCP server each tool comes from, the model can reason about related capabilities, such as seeing all the email server's tools together.